Three checks help when Zoom Contact Center events seem to go missing. Were listeners attached before the channel or session started? Is the event covered for that particular channel and engagement phase? Are network or security layers blocking webhook deliveries? The Zoom plugin for Claude applies this pattern to absent engagement events, to a missing `contact_center.user_status_changed`, and to documented events that do not fire as expected in a lifecycle, under "Event Gaps and State-Change Confusion".